A set of 25-35 PNG/JPG charts, packaged in a .zip file, supplies the visuals for an equity research initiation report. Creating them calls for external data as well as the company research, financial model and valuation from Tasks 1, 2 and 3. The step responsible is Chart Generation, Task 4 of the five-task initiating-coverage skill in the anthropics/financial-services GitHub repository.